**Vendor number twenty-five, and no word from the assistant**

An event-planning service has an agent on `claude-fable-5-1` check caterers, venues and florists one tool call after another. Early on, organizers read a note before most checks. Deep into the list, calls go by without comment.

The notes are progress updates: `thinking` blocks that sit right before the tool call they introduce. Their text comes back, in beta, with `display: "updates"` and the `thinking-display-updates-2026-08-18` header; the default, `"omitted"`, leaves them empty. Supported models such as `claude-fable-5-1` write them less frequently in long chains of tool calls, which explains the fading commentary. One way to get more is to ask in the system prompt:

```text
Keep the organizer posted while you work through vendors. Say which one you are checking next and why.
```

Each note counts toward `usage.output_tokens` at its full length, even though the returned text is a summary.